Ask two questions about each tool you give an agent on Claude Managed Agents (beta). Can you reverse what it changes outside the sandbox? Are you comfortable with it running on the strength of relayed end-user text, or text inside a tool result? A "no" to either points to `always_ask`, which holds the call for your approval. For most other tools the recommendation is `auto`, where the server evaluates the call. These values go in the tool's permission policy, the setting that decides whether a call is allowed, held or evaluated.